An MCP feature can still appear in the specification while already being on its way out. The Model Context Protocol revision 2026-07-28 labeled such features Deprecated: they stayed in the specification, their removal was planned under the feature lifecycle and deprecation policy, and anyone building a new client or server should avoid them. A developer who wants to check whether a given feature has this label can look it up in the deprecated features registry, where every currently Deprecated feature is tracked.